`mcpServers` and `hooks` are optional frontmatter fields for Claude Code subagents. `mcpServers` adds MCP servers on top of any the subagent inherits. Each entry is either the name of a server that is already configured, such as `"slack"`, or an inline definition whose key is the server name and whose value is a full MCP server config. `hooks` defines lifecycle hooks scoped to that subagent. Claude Code ignores both fields for plugin subagents, meaning subagents supplied by installed plugins.